**Migration guide: from cURL prototypes to an SDK for the Claude Tag API**

Prototypes for the Claude Tag API, the beta that lets Claude Enterprise organizations manage Claude Tag in Slack, often start as cURL commands. Moving to an SDK changes how much of the request you write yourself.

**Step 1. List what the prototype sends.** A working cURL call has these options:

```bash
-H "x-api-key: $ANTHROPIC_API_KEY"
-H "anthropic-version: 2026-10-21"
-H "anthropic-beta: experimental-claude-tag-2026-10-21"
-H "content-type: application/json"
```

The first three go on every request. The last belongs only on a request with a JSON body. `ANTHROPIC_API_KEY` is the variable that Anthropic's samples use for the key.

**Step 2. Drop the version and beta lines.** The SDKs send `anthropic-version` and `anthropic-beta` for you. Keep both in any cURL commands that remain, since omitting the beta header turns every response into a `404`.

**Step 3. Find the namespace.** The endpoints live under `client.beta.organization.claude_tag`, with these language-specific spellings:

- C# and Go: `client.Beta.Organization.ClaudeTag`
- Java: `client.beta().organization().claudeTag()`
- PHP: `$client->beta->organization->claudeTag`
- Rust: `client.beta().organization().claude_tag()`
- TypeScript: `client.beta.organization.claudeTag`

**Step 4. Keep the same key.** It remains an Enterprise Admin API key created in claude.ai; one created in the Claude Console doesn't work.

**Step 5. Consider the CLI for shell work.** Scripts that stay in the shell can use the `ant` CLI, where the endpoints are under `ant beta:organization:claude-tag`. It supplies the same two headers as the SDKs.